A developer who prefers to stay inside an editor doesn't lose any Claude Code functionality by doing so, because the editor integrations carry the same features. For Visual Studio Code the integration takes the form of an extension, and for JetBrains it is a plugin. These two, the VS Code extension and the JetBrains plugin, are how Claude Code, the AI coding agent from Anthropic, runs embedded in the editor.